An analytics assistant for a retail chain gets a refusal midway through a sales analysis. The developer prefers a clean redo by a different Claude model to a patchwork of two models' output.

Resumable Messages (beta, header `resumption-2026-10-08`) allows that when `stop_details.resumption.type` is `available_on_other_model`. Retry within 5 minutes with the token in `resumption.token` and an allowed `model`, and put none of the turn's complete content blocks in `messages`. The other model then starts the turn again. It also starts again whenever the refusal came before any block completed.

A fresh start has two consequences for the code. Server tools can run again, so the assistant should expect repeated tool activity. The earlier blocks should be discarded, and `container` should be sent as the first request of the turn sent it.